A solo founder is building the website for his pottery subscription business. The pages that AI tools have produced for him work, but they look like many other machine-made sites, and he wants something with its own character that is also fit to ship.

Frontend Design, a plugin in the Claude marketplace, addresses this problem. According to its listing, the plugin generates distinctive, production-grade frontend interfaces that stand out from generic AI-generated designs. The frontend is the part of a site that visitors see and interact with. The listing says the plugin enables Claude to create polished code with four qualities: bold aesthetic choices, distinctive typography and color palettes, high-impact animations, and context-aware visual details. To use it, the founder installs the plugin and asks Claude to build the interface, and the skill activates automatically.